**Which fields and events should a failure detector read for Claude Managed Agents sessions with async tools? C# client, currently switching on `StopReason` only.**

Add two inputs to the one you have. For a Claude Managed Agents (beta) session with async tools, catching a model refusal or a failed turn takes all three of these:

- `StopReason`, which you already read (`stop_reason` in Python, `stopReason` in Java and PHP)
- `StopDetails` on idle events (`stop_details` in Python, `stopDetails` in Java and PHP)
- `session.error` events on the stream

Go uses the same capitalized names as C#. After such a stop, the scripts that the agent wrote to make its tool calls can stay open and keep the session `running`.